# Worked example: answering a three-action computer use batch

An application calls `claude-opus-5-6` through the Claude Messages API with the computer use toolset, `computer_toolset_20260801`, which needs no beta header. The model returns three `tool_use` blocks in one response, each with `"toolset_name": "computer"`:

| `id` | `name` | `input` |
|---|---|---|
| `toolu_01HqCF3nJ4Vzr8sTkPZ2wxYA` | `left_click` | `{"coordinate": [640, 60]}` |
| `toolu_01Ppr3sZ3TnE9m6VUu4RyH2K` | `type` | `{"text": "pictures of cats"}` |
| `toolu_01Xf5W1sD8Q9aBcJ7kLmN2pQ` | `screenshot` | `{}` |

The `name` identifies a member tool, one of the toolset's individual actions, and `input` holds its arguments. A short planned sequence like this is a batch action. It looks the same as parallel tool use, but the application executes the blocks one after another instead of concurrently.

All three succeed, so a single `user` message carries three results, each tied to its call by `tool_use_id`:

```json
{
  "role": "user",
  "content": [
    {
      "type": "tool_result",
      "tool_use_id": "toolu_01HqCF3nJ4Vzr8sTkPZ2wxYA",
      "toolset_name": "computer",
      "content": [{ "type": "text", "text": "OK" }]
    },
    {
      "type": "tool_result",
      "tool_use_id": "toolu_01Ppr3sZ3TnE9m6VUu4RyH2K",
      "toolset_name": "computer",
      "content": [{ "type": "text", "text": "OK" }]
    },
    {
      "type": "tool_result",
      "tool_use_id": "toolu_01Xf5W1sD8Q9aBcJ7kLmN2pQ",
      "toolset_name": "computer",
      "content": [
        {
          "type": "image",
          "source": {
            "type": "base64",
            "media_type": "image/png",
            "data": "iVBORw0KGgo..."
          }
        }
      ]
    }
  ]
}
```

The click and the typing get a brief `OK`, while the screenshot gets an image. An image is needed only for `screenshot` and `zoom`. A `cursor_position` call would be answered with the coordinates written as text. Each result repeats `"toolset_name": "computer"`, because the API rejects a member result that lacks the field or names a toolset other than the one on its `tool_use` block.